A structural engineering firm has an agent that drafts inspection reports. For tricky findings, the developer rigged a workaround: her code waits until the agent finishes, sends the draft to a second model, and pastes the critique back as a new user message. The advice arrives only after the agent has completed its turn.

Claude Managed Agents can give a session an advisor, a model that it consults mid-turn. Because the consultation happens during the turn, the guidance can arrive while the report is still being worked on.

The setting goes inside the agent's `multiagent` configuration, with `model` naming the advisor:

```json
"advisor": {
  "type": "enabled",
  "model": "<advisor model ID>"
}
```

Consultations use consultation threads, and delivery is either plaintext or redacted. She applies the change with `POST /v1/agents/{id}`; running sessions keep their pinned version, and new sessions get the latest unless they pin one.